A message in the add-in pane, where Claude's help would normally appear, can mean that the open document, email, or draft carries a blocked Microsoft Purview label or a label Claude can't check. This applies in Claude for Excel, PowerPoint, Word, and Outlook. The protection depends on the add-in having the organization's list; while the list fails to load, blocked content may be read and used. The feature is sensitivity label blocking, in beta for Enterprise plans.